On a Claude Managed Agents turn that completes normally, the finished `agent.message` reaches the stream before the model request is reported as ended. The live-preview events that lead up to it sit inside the same request span. The session first reports `session.status_running`, then `span.model_request_start`. Next come the announcement `event_start`, the `event_delta` text fragments and the buffered `agent.message`. This ordering is fixed only for normal turns, since an error or interrupt can remove the buffered message. The last event of the sequence is `span.model_request_end`.